**Q: Doing a final edit pass on an Agent Skill about forms and APIs. Which synonym clusters should I hunt for?**

Look for any concept that goes by more than one name, then choose one term and use it throughout the Skill. Three typical clusters are:

| Keep | Replace |
|---|---|
| API endpoint | URL, API route, path |
| field | box, element, control |
| extract | pull, get, retrieve |

If one step says "pull the value from the box" and a later step says "retrieve the element," rewrite both around "extract" and "field." The reason is practical: consistent terminology helps Claude parse and follow the Skill's instructions. Apply the same test to the vocabulary of your own domain.